A cluster Service range outside RFC 1918 falls outside the default ranges that the Claude Enterprise MCP tunnel proxy, `mcp-proxy`, may connect to. Opening it up calls for the tightest range that covers the address, listed next to the private ranges that other servers still need. On Helm, the lines are indented under `gateway.config` in `values.yaml`:

```yaml
gateway:
  config:
    upstream:
      allowed_ips:
        - 10.0.0.0/8
        - 100.64.12.0/22
```

Docker Compose takes the same `upstream` block at the top level of `config/mcp-proxy.yaml`. Merge into any existing `upstream` key so that there is only one, then apply the change to put the new `upstream.allowed_ips` in use.